**Telling the Claude API which file to delete**

A deletion request to the Claude API identifies its target by file ID, and that ID travels in the URL. It is a string, such as `file_011CNha8iCJcU1wXNR6q4V8w`, written directly after `/v1/files/` in a `DELETE` request. No other value is filled into this route, because the Delete File endpoint defines exactly one path parameter. That parameter is called `file_id`, which is why the route appears as `DELETE /v1/files/{file_id}`.